The argument `transport="streamable-http"` switches an MCP Python SDK server to the Streamable HTTP transport. For a test on your own computer, the `mcp.run()` line that starts the server is the only one to change:

```python
if __name__ == "__main__":
    mcp.run(transport="streamable-http")
```

Start the server with this command and leave it running:

```bash
python path/to/server.py
```

The server is ready once the terminal prints `Uvicorn running on http://127.0.0.1:8000`.